Three weeks into bar study, Devon keeps scoring poorly on Contracts while his schedule still treats it like any other subject. He would like the plan to react. In the law-student plugin of Anthropic's claude-for-legal repository, the study-plan skill tells Claude to adapt the plan at two moments: on the next update run, or when any skill detects that the plan is stale. Devon can trigger the first himself:

```
/law-student:study-plan --update
```

Claude works from `session_history`, the record of completed sessions in `study-plan.yaml`. A subject with consistently low scores is promoted in `priority` and in `weekly_hours`, the two per-subject settings for rank and time. Weak subtopics within a subject are flagged for the next scheduled session on that subject. The promotion depends on scores being consistently low, which describes Devon's run of Contracts results.